A security engineer at a grocery delivery service has the right JSON bytes for an Anthropic access event but gets the wrong digest. His code runs SHA-256 over the JSON alone and joins child hashes with no prefix.

The Access Transparency transparency log, in beta for eligible customers on the Claude Compliance API, is a Merkle tree hashed per RFC 6962. An entry is the version byte followed by the UTF-8 bytes of the canonical JSON. A leaf hash is `SHA-256(0x00 || entry)`, and an interior node is `SHA-256(0x01 || left || right)`. In Python:

```python
import hashlib

def leaf_hash(version: int, canonical_json: str) -> bytes:
    entry = bytes([version]) + canonical_json.encode("utf-8")
    return hashlib.sha256(b"\x00" + entry).digest()

def node_hash(left: bytes, right: bytes) -> bytes:
    return hashlib.sha256(b"\x01" + left + right).digest()
```

For a version `0x02` leaf, the hashed bytes start with `0x00`, then `0x02`, then the JSON.